`vaults.update` is the IAM permission for creating, changing or deleting a credential stored in a vault on Claude Models on Google Cloud (Anthropic managed). `vaults.create` and `vaults.delete` apply to the vault itself and do not authorize those credential operations. Two other permissions cover further credential actions: `vaults.archive` authorizes archiving a credential, and `vaults.get` authorizes reading one.